When the full dataset behind a Genie query is needed, the tool to call is `genie_get_query_result`. That call is optional, and it is distinct from getting Genie's response, which is the job of `genie_poll_response`. The question itself is posed with one of two tools, `genie_ask` or `view_ask`. This division of tasks belongs to the Databricks Genie connector, which Claude uses to query Databricks Genie over MCP.